**My agent has to hit build tooling that only exists on our own servers. Can Claude Managed Agents run its commands there, and would the model move too?**

The commands can run on your servers, but the model stays where it is. Claude Managed Agents gives a session's tool calls two possible homes. Cloud sandboxes are isolated Linux containers on infrastructure that Anthropic manages, and the session's tools and code run inside them. Self-hosted sandboxes live on your own infrastructure and run the agent's tool calls there. The second option matches your case. What it relocates is the execution of tool calls and nothing more: with a self-hosted sandbox, Claude continues to run on Anthropic's side.